Late in the year, a portfolio manager wants to know which batches of coins are worth far less than what the firm paid for them, and how long the older batches have been held.

The tres-report-analyzer skill in the TRES Finance plugin for Claude Code has a checklist for TRES cost basis reports: Cost Basis Stack, Cost Basis Inventory and Cost Basis Roll Forward. It directs Claude to look at total cost basis and unrealized gains, and at the lots with the largest unrealized losses, which the skill calls tax-loss harvesting candidates. It also checks the age of lots, asking whether any are very old, and impairment amounts if applicable.

The manager can upload a Cost Basis Stack export, a single `raw_data` tab with Purchase Date and Remaining Quantity columns, and ask for a review.